Nadia's error handler for her Claude project labeling tool only looks at the HTTP status, so every 400 shows up in her alerts as "bad request" with no hint of the cause.

Update Project Tags, the Claude Admin API endpoint in beta for eligible Claude Enterprise organizations, puts a specific code in `error.details.error_code` of the response body, and her handler should read that field. With HTTP 400 the codes include `cmek_key_disabled`, `invalid_tag_value` and `tag_key_archived`, along with `tag_value_archived`, `tag_value_not_on_list`, `too_many_unlisted_tag_values` and `unknown_tag_key`. With HTTP 403 the code is `sandbox_egress_restricted`. The endpoint can also return the general HTTP errors that any method may return, so Nadia should keep a fallback branch for responses that carry none of these codes.